Claude's visual tokens each stand for a single 28×28-pixel block of an image, and they are the basis on which Claude vision processes and bills pictures. Counting them means dividing the width by 28, dividing the height by 28, rounding both results up and multiplying: `⌈width / 28⌉ × ⌈height / 28⌉`. A 200x200 px image needs 8 patches in each direction, because 200 / 28 rounds up to 8, so it costs 64 visual tokens. An image larger than the model's resolution limits is normally downscaled before processing, which caps the count.